**Q: We have a huge repository. Is the Claude Security plugin in Claude Code all-or-nothing? I figured it could only scan the entire tree.**

It isn't limited to the whole tree, and on a large repository you should scan one area at a time. Run `/claude-security` and pick **Scan codebase**. The plugin reads your repository and then offers focused scopes, such as your API layer or your authentication code. Choose one, and the run sizes itself to what you picked.

To see what a scoped run looked at, read the coverage section of its report, which states what was examined and what wasn't. You can run another scan on a different area anytime, for example authentication code today and the API layer next.